Personal preferences held by the members of an organization can be listed through a beta endpoint in Anthropic's Compliance API. A caller puts the organization's identifier in place of `{org_uuid}` and sends a GET request to the `user_preferences` path below it. Anthropic's reference states plainly: "This endpoint is in beta."

```http
GET /v1/compliance/organizations/{org_uuid}/user_preferences
```